**Can one Claude request have more than one cache point? If so, in what order?**

It can. With prompt caching, a single request to Claude may set multiple cache breakpoints, which are markers indicating content to store and reuse on later requests. The caching order follows this sequence:

1. Tool schemas
2. System prompt
3. Message history

As an example of why several breakpoints help, suppose you mark both the tools and the system prompt, then change only the system prompt. The tools, which come first, are read from the cache while the new system prompt is written to it. That works only if the tools alone reach the minimum cacheable length, since a breakpoint whose content up to that point is under the minimum writes nothing.